# Annotated Request: The Three Messages That Return a Tool Result to Claude

A library assistant on the Claude API uses `claude-sonnet-5-5` with thinking. Claude has asked to run a catalog tool, and the application answers with these messages.

```json
{
  "messages": [
    { "role": "user", "content": "Is Middlemarch on the shelf?" },
    {
      "role": "assistant",
      "content": [
        { "type": "thinking", "thinking": "", "signature": "EqMBCkYICxIM..." },
        {
          "type": "tool_use",
          "id": "toolu_01CswdEQBMshySk6Y9DFKrfq",
          "name": "check_catalog",
          "input": { "title": "Middlemarch" }
        }
      ]
    },
    {
      "role": "user",
      "content": [
        {
          "type": "tool_result",
          "tool_use_id": "toolu_01CswdEQBMshySk6Y9DFKrfq",
          "content": "2 copies available"
        }
      ]
    }
  ]
}
```

**Message 1** repeats the patron's question.

**Message 2** is Claude's own output, returned whole. The `thinking` field is an empty string here, and the block still goes back together with its `signature`. Claude is in the middle of one response and needs the reasoning behind the call. With the message untouched, it picks up from that reasoning. With every thinking block removed, the reasoning is gone, even if the request succeeds. The `tool_use` block keeps its `id`, `name`, and `input`.

**Message 3** delivers the outcome. Its `tool_use_id` equals the `id` in message 2.

The reply may or may not contain a new `thinking` block, because Claude weighs the need afresh on each request. Most of the reasoning typically lands on the first request after user input, and a request like this one, which only processes a tool result, can skip thinking at any effort level, `xhigh` and `max` included. Applications built on the tool runner don't assemble message 2 by hand, since the runner returns the blocks itself.